A travel company runs its internal itinerary tool on Claude Platform and a reporting tool on Claude Platform on AWS. The platform engineer wants to know which changes would permanently start logging Anthropic staff access. That log is Access Transparency, which can't be turned off once on, and it activates one workspace at a time.

On Claude Platform, and on Claude Models on Google Cloud (Anthropic managed), three actions trigger it for a workspace: turning on Enterprise Frontier Safeguards (EFS, in beta), attaching a customer-managed key, or turning off Anthropic Human Review. On Claude Platform on AWS, the triggers are turning on EFS for the workspace or attaching a customer-managed key to it. Switching off Anthropic Human Review in the itinerary workspace would therefore activate it there, while the AWS list contains only those two actions.